**Suppose someone sends us a demand and our answer is to make a demand of our own right back. Does the litigation-legal plugin keep that in the same inbound folder as the letter we got?**

No, it goes to a different place. In the litigation-legal plugin of Anthropic's anthropics/claude-for-legal repository, when the response to an inbound demand is itself an outbound demand (a counter-demand), the triage hands off to `/demand-intake` pre-populated. The resulting outbound demand lives in `demand-letters/`, the plugin's folder for outbound demands, rather than in `inbound/`. It carries a cross-link back to the inbound folder of the demand that prompted it, so the two sides of the exchange stay connected.